**I take it the restricted pod security label only matters where the sandboxes run, so I skipped it on the server namespace. Fine for self-hosted Claude Managed Agents?**

The Kubernetes install labels both namespaces, so add it there too. `cma-server`, which holds the servers, and `cma`, which holds the dispatcher and sandbox pods, each get the same two labels right after they are created: `pod-security.kubernetes.io/enforce=restricted` and `pod-security.kubernetes.io/enforce-version=latest`.

```bash
kubectl label namespace cma-server pod-security.kubernetes.io/enforce=restricted pod-security.kubernetes.io/enforce-version=latest
kubectl label namespace cma pod-security.kubernetes.io/enforce=restricted pod-security.kubernetes.io/enforce-version=latest
```

In the install sequence, you create and label each namespace yourself before running `helm install` for the chart that goes into it.